**Q: What values can the marketplace default take in the Claude Plugins API? And how do I clear it later?**

The Update Plugin Marketplace endpoint (`POST /v1/organizations/plugin_marketplaces/{marketplace_id}`) reads the body parameter `default_installation_preference`, of type `PluginInstallationPreference`. It accepts four values: `required`, `auto_install`, `available` and `not_available`. The value becomes the organization-wide installation setting of every Plugin in the marketplace that lacks one of its own.

```json
{
  "default_installation_preference": "available"
}
```

You can't clear it. After a default has been set, you can switch it to another of the four values, but you can't remove it, so decide deliberately before the first call. The endpoint works for Claude Enterprise organizations only, and not for those with HIPAA readiness enabled.